**Is the OpenAI SDK route limited to a few Claude models?**

*I heard that only certain Claude models could be called with the OpenAI SDK. I want to compare `claude-opus-5-6`, `claude-sonnet-4-6` and `claude-haiku-5-5`. Which are allowed?*

All three work. OpenAI SDK compatibility, the layer that lets an official OpenAI SDK call Claude, is available for every model on the Claude API, through the Messages API. Set the base URL to `https://api.anthropic.com/v1/`, use a Developer API key from the Claude Console, and put the Claude model name in `model`. Comparing models is what the layer is mainly meant for. For most use cases it isn't considered a long-term or production-ready solution.